**My CLI flag is optional, so I end up with an `Option`. If the user skips it, I want that field absent from the Claude request. Do I need an `if let` around the setter?**

No branch is needed when the field is nullable, meaning it accepts `null`. In the beta Anthropic Rust SDK, call `.or_unset()` on the `Option` and pass the result to the field's setter. When the value is `None`, the field is left out of the request altogether.

The method appears only after this import:

```rust
use anthropic::OptionExt;
```

The same import also brings `.or_null()`, which is not what you want here: for `None` it sends an explicit `null`, and that often clears a stored value.